**Q: Quick one. Do I need to switch message threads on in Claude Code, or is it already running?**

For most people it is already running. Anthropic's November 2, 2026 changelog says message threads are on by default for most Claude Code users, which is "most" and not "all." Message threads are the public beta feature in which the first request sends the full conversation and later requests send only the new messages plus the previous response's ID. The default applies to Claude Code. Developers writing their own API requests opt in separately by adding the `thread` parameter and the `message-threads-2026-08-12` beta header.